**I'm sketching a small admin screen for the files our Ruby app has sent to Claude. Can the SDK show, inspect and remove them, or is it upload-only?**

It covers all of that. In the Anthropic Ruby SDK, the Files API lives at `client.files`, which offers five methods:

- `upload` sends a file, from disk or from memory.
- `download` fetches a file that Claude generated so you can save it.
- `list` lists files and supports `auto_paging_each` for iterating across pages.
- `retrieve_metadata` gets a file's metadata.
- `delete` removes a file.

An admin screen would lean on `list`, `retrieve_metadata` and `delete`. The Files API is out of beta, so these calls take no beta header, and they require Ruby SDK version 1.64.0 or later.